Generation in the Claude Messages API can end on a word that you pick, such as `END` or `STOP`, instead of running to a natural finish. After such a stop, two response fields explain what happened: `stop_reason` is `"stop_sequence"`, and the separate `stop_sequence` field gives the string that fired. In Python:

```python
if response.stop_reason == "stop_sequence":
    matched = response.stop_sequence
```

The words themselves are sent as a list, for example `["END", "STOP"]`, in the request parameter `stop_sequences`.